At a small travel agency, the one backend engineer keeps a folder of hand-written nested hashes. Some describe the arguments of functions Claude may call, and others describe the shape of the data he wants Claude to return. He maintains the two sets in different styles and keeps mixing them up.

Input schemas in the Anthropic Ruby SDK cover both jobs with one mechanism. An input schema is a structured data class that subclasses `Anthropic::BaseModel` and lists its fields in Ruby. These classes are used for tools, which let Claude call external functions, and also for structured outputs. He can therefore write both kinds of definition the same way:

```ruby
class GetWeatherInput < Anthropic::BaseModel
  required :location, String, doc: "The city and state, e.g. San Francisco, CA"
  optional :unit, Anthropic::EnumOf[:celsius, :fahrenheit], doc: "Temperature unit"
end
```

A tool class attaches such a model with `input_schema GetWeatherInput`.